A hotel chain on Claude Enterprise has several Claude Tag Bundles. Its platform engineer wants a script that updates each bundle's credentials for outside services and keeps the lists of permitted and forbidden websites in step with a central file.

The Claude Tag API covers both jobs. Since December 22, 2026, it can manage a Claude Tag Bundle's service credentials and its allowed or blocked domains. The endpoints are in beta, are for Claude Enterprise organizations, and require the `experimental-claude-tag-2026-10-21` beta header, so the script must include that header on these requests. For authentication, existing Enterprise Admin API keys with the `write:claude_tag` scope can make these changes. The engineer can reuse a current key if it carries that scope. It also means that any other key in the organization with `write:claude_tag` is able to change bundle credentials and domains.